**Four lookups in the middle of a bug fix**

Halfway through fixing a data pipeline, Marcus needs several things at once: the exact words a colleague used on a call, an email about the same problem, the date of the follow-up meeting, and a reminder of which vendor was involved. He would rather not stop coding to hunt for each one.

The Circleback plugin, listed in the Claude plugin marketplace for Claude Code, covers each of these lookups. It gives access to meeting transcripts, searches through emails, looks up calendar events, and finds information about people and companies the user has interacted with. Its listing stresses that all of this happens "without leaving your development workflow." Marcus can therefore check the transcript, the email, the calendar entry and the vendor from Claude Code, through the plugin's connection to Circleback's hosted MCP server.